**Q: PostToolUse hook in Claude Code: exit 2 sends stderr back to Claude, yes?**

A: Yes. According to the hook-development skill in the plugin-dev toolkit, a PostToolUse hook executes after a tool completes and is used to react to results, provide feedback or log. The skill describes three output behaviors for it. When the hook exits with code 0, its stdout is shown in the transcript. When it exits with code 2, its stderr is fed back to Claude. A `systemMessage` from the hook is included in context. A hook that finds a problem in a tool's result can therefore write the details to stderr and exit 2 so that Claude receives them.